Nadia works in a warehouse operations channel on Slack, where everyone calls the second loading area "the annex." She has explained the nickname to Claude three times and wonders whether an administrator has to record it somewhere.

No administrator is needed. Claude Tag has channel memory, which holds facts Claude saves while working in a channel, and anyone in the channel can shape it by telling Claude. Nadia can write something like "remember for this channel: the annex is loading area two."

Channel memory has a limit worth knowing. Custom instructions, the standing guidance Claude reads in every session at a scope such as a channel or workspace, outrank it. If an Owner or Claude Tag admin has written an instruction that conflicts with what Nadia said, the instruction takes priority over the remembered fact.